**Who owns the top-level defaults for Claude in Slack?**

*Q: I keep hearing about "org defaults" for Claude Tag. Who sets those, and should my script copy their values onto each channel to be safe?*

An organization owner sets your organization's Slack defaults in claude.ai. Claude Tag settings control whether Claude is on in Slack and how it behaves, and by default a channel inherits them from its workspace and from those organization defaults.

Don't copy the values down. When a channel is meant to follow the defaults or its workspace, leave the setting alone on that channel. A workspace change applies only in channels that don't set their own value, apart from instructions, which add up. Save channel updates through the Claude Tag API (beta, Claude Enterprise only) for channels that need to differ.